The Caffeine connector for Claude, which links Claude to the Caffeine AI app builder, has seven project and workspace tools:

```
caffeine_create_project
caffeine_delete_project
caffeine_list_projects
caffeine_list_workspaces
caffeine_show_project
caffeine_show_project_preview
caffeine_go_live
```

They appear in the connector's Claude marketplace listing alongside its chat and session tools. Per that listing, any action that creates, changes, or deletes a project always asks first.